# Decision guide: in-process or external MCP servers in the Claude Agent SDK for Python

An MCP server offers tools that Claude can call. The Claude Agent SDK for Python accepts two kinds through the `mcp_servers` option of `ClaudeAgentOptions`: in-process SDK MCP servers, which hold custom tools written as Python functions, and external servers, which run as separate processes.

**Choose an in-process SDK MCP server when the tools are Python functions in your application.** It has five advantages over an external server:

- There is no subprocess to manage, because the server shares your application's process.
- Tool calls perform better, because they carry no IPC (inter-process communication) overhead.
- Deployment is simpler, with one Python process instead of several.
- Debugging is easier, since all the code executes in the same process.
- Tools are type safe, being direct Python function calls with type hints.

**Configure an external server when the tools run as a separate program.** Give it a name and a dict with `"type": "stdio"`, a `"command"` and, optionally, `"args"`:

```python
from claude_agent_sdk import ClaudeAgentOptions

options = ClaudeAgentOptions(
    mcp_servers={
        "calculator": {
            "type": "stdio",
            "command": "python",
            "args": ["-m", "calculator_server"]
        }
    }
)
```

**Use both when your tools are split between the two kinds.** The choice is made per entry, so one dict can hold a server object beside a stdio configuration. Below, `sdk_server` stands for an object returned by `create_sdk_mcp_server`, and the external entry omits `"args"`:

```python
options = ClaudeAgentOptions(
    mcp_servers={
        "internal": sdk_server,      # In-process SDK server
        "external": {                # External subprocess server
            "type": "stdio",
            "command": "external-server"
        }
    }
)
```

Custom tools are enabled by `ClaudeSDKClient`, the SDK's class for bidirectional, interactive conversations, unlike the `query()` function. Plan on that client if you pick the in-process route.